Before pointing an existing Claude Haiku 4.5 integration at Claude Haiku 5.5, check the request body for three fields to delete. Leaving them in can cause the Claude API to return an error, so this breaking change needs a code edit and can't simply be ignored. The fields are the sampling parameters, named `temperature`, `top_p`, and `top_k`, and Claude Haiku 5.5 requests should be sent without any of them.